**Seeing what plugin content members are served in Claude Enterprise**

An administrator who wants to know what members actually get from each plugin needs only one list request in the Claude Enterprise Plugins API. Every entry returned by `GET /v1/organizations/plugins` reports the display name, description, manifest version, scan result, components, and reach of the version being served, which can differ from the newest one. Those values appear as `display_name`, `description`, `manifest_version`, `content_scan`, `components`, and `reach` (`contained`, `privileged`, `remote`, or `null`). The entries cover plugins in the organization's marketplaces as well as those in members' personal marketplaces, and each entry is a plugin object.